The workflow in the skill-development skill (plugin-dev plugin, anthropics/claude-plugins-official) closes with three steps that apply once a Claude Code plugin skill has been written. Step 6, "Validate", checks the description, the writing style and the organization. Step 7, "Test", verifies that the skill loads on its expected triggers, the user queries that should cause Claude to use it. Step 8, "Iterate", improves the skill based on usage.